The coordinator of a training summit asks her developer whether records about participants can be handled for the whole summit and also for one workshop within it. In the Zoom Events API, attendee actions exist at both levels. The Zoom plugin's Events reference, in Anthropic's knowledge-work-plugins repository, lists four operations under the Attendee Actions tag:

```
GET   /zoom_events/events/{eventId}/attendee_action                       ListEventAttendeeActions
PATCH /zoom_events/events/{eventId}/attendee_action                       UpdateEventAttendeeActions
GET   /zoom_events/events/{eventId}/sessions/{sessionId}/attendee_action  ListSessionAttendeeActions
PATCH /zoom_events/events/{eventId}/sessions/{sessionId}/attendee_action  UpdateSessionAttendeeActions
```

For the summit as a whole, the developer uses the event-level path, which needs only `{eventId}`. For a single workshop, he uses the session-level path, which also needs `{sessionId}`. At either level, GET lists the attendee actions and PATCH updates them. The final path segment is singular: `attendee_action`.